The office manager of a small architecture studio is asked by a colleague whether it's fine to add a plugin to Claude. On the plugin's page she sees a label next to the developer tier and wants to know what it tells her about who made the thing.

In the Claude plugin marketplace, that label can read Verified. The marketplace defines it this way: "Verified plugins come from developers whose identity Anthropic has verified." The definition concerns the developer's identity, and the party doing the verifying is Anthropic. Theme Examples, the plugin that adds thirty-eight animated backdrops behind the chat in the desktop app, is one listing that carries the Verified tier. To check a plugin, she reads the Developer tier line on its page, where a Learn more link sits beside the definition.